Only two events end the storage of a file uploaded for use with Claude: an explicit delete, or arrival at the expiration configured for that file. Until then, the file is retained. This behavior belongs to the Files API on Claude Platform, which is not eligible for zero data retention, abbreviated ZDR.